# Briefing: runtime and launch for MCP TypeScript SDK v2 servers

**Scope.** Anthropic's anthropics/skills repository on GitHub includes, within its mcp-builder skill, a Node/TypeScript guide to building Model Context Protocol (MCP) servers. The guide targets v2 of the MCP TypeScript SDK, package `@modelcontextprotocol/server`, and calls it the current stable release. Teams whose code already relies on the v1 package, `@modelcontextprotocol/sdk`, are directed to the v1 guide or told to migrate first.

**Runtime.** The minimum Node.js version rose from 18+ in v1 to 20+ in v2. The guide's template package.json includes these fields:

```json
"type": "module",
"bin": { "{service}-mcp-server": "dist/index.js" },
"engines": { "node": ">=20.3" }
```

**From source to entry point.** The file `src/index.ts` contains the `createServer()` factory that builds the server, and it also selects the transport. Supporting code sits beside it: `src/api.ts` for the upstream API client and error messages, `src/constants.ts` for `API_BASE_URL` and `CHARACTER_LIMIT`, and `src/tools/` for a `registerXxxTools(server)` function covering each domain. The build writes to `dist/`, where `dist/index.js` is the entry point. For a self-check, the layout reserves `scripts/smoke.ts` for a client script.

**How hosts start it.** A host can run `npx -y {service}-mcp-server` when two conditions hold. The `bin` field shown above points at `dist/index.js`, and `src/index.ts` opens with this line:

```typescript
#!/usr/bin/env node
```

**Reference material.** The full v2 documentation is indexed at `https://ts.sdk.modelcontextprotocol.io/v2/llms.txt`, and a markdown copy of every page is served at that page's `.md` URL.